**Q: Procurement just says we have "Claude through Microsoft Foundry." Is that enough information to know whether my model can summarize a conversation when my app asks?**

Not quite. The feature you're describing is on-demand compaction, a Messages API beta in which a request with the `compaction` parameter returns a summary in place of a reply. Its model support on Foundry depends on who hosts the offering, so find out whether your deployment is Microsoft Foundry (hosted on Anthropic) or Microsoft Foundry (hosted on Azure). The Anthropic-hosted offering lists 17 models. The Azure-hosted one is shorter, at seven: Claude Opus 5.5, Claude Opus 5, Claude Opus 4.8, Claude Sonnet 5.6, Claude Sonnet 5.5, Claude Sonnet 5 and Claude Haiku 5.5. Both offerings require the `compact-2026-09-04` beta header.